**To initialize Zoom Phone Smart Embed, I post a message with my config to the iframe, correct?**

Correct, going by the Smart Embed postMessage Bridge Pattern in the phone skill of the partner-built Zoom plugin (anthropics/knowledge-work-plugins). The host page posts an object whose `type` is `zp-init-config` and whose `data` field carries the configuration. The example wraps that in a function called `initSmartEmbed`:

```javascript
const ZOOM_ORIGIN = 'https://applications.zoom.us';
const iframe = document.querySelector('#zoom-embeddable-phone-iframe');

function initSmartEmbed(config) {
  iframe?.contentWindow?.postMessage({
    type: 'zp-init-config',
    data: config,
  }, ZOOM_ORIGIN);
}
```

Timing matters as well. The example says Smart Embed's reliability depends on strict initialization order, and it advises calling the APIs only after the iframe readiness callback.